Amazon CloudWatch Omni, Arize AI, Databricks, Langfuse and Splunk are the five partners for Claude OpenTelemetry traces whose descriptions mention evaluation. CloudWatch Omni is for building, observing, evaluating and optimizing agents. Arize AI is a unified observability and evaluation platform for AI, and Databricks is a unified AI control plane for observability and evaluation. Langfuse is an open-source agent observability and evaluation platform, while Splunk observes, evaluates and secures agents. All five receive traces (full records of requests) from the Claude API and the Anthropic SDK over the OpenTelemetry Protocol (OTLP).